**Claude Cowork asks me before it deletes anything, so I'm basically covered on safety, right?**

Only partly. In Claude Cowork, Claude always asks before deleting files, and in the default permission mode it also asks before sending or sharing. Note the condition on that second part: the send-and-share confirmation belongs to the default mode, while the delete confirmation always applies.

Treat these prompts as the floor. Cowork is an autonomous tool with access to your files, apps and connectors, so you're expected to add your own precautions to keep it from doing something you didn't intend. Those include choosing a narrow working folder, backing up what you can't replace, writing unambiguous prompts and reading confirmations before you approve them.